The `missing-recurring-invoices` skill in the Wflow plugin for Claude is intended for accountants. It finds regular received invoices, such as those for rent, energy, licences and services, that are missing in wflow.com for a month. It then prepares an Excel basis for accruals, with details that include the amount, cost centre, contract and activity.